Two teammates at a furniture retailer disagree. Gideon wants the quickest possible replies in the store's chat widget, while Farah worries that answers about assembly problems will get worse. Each wants one rule for choosing a Claude model.

The guidance recorded in the evaluation of the Claude Cookbook guide on retrieval augmented generation (published July 2, 2024, in the Claude 3 era) favored neither side outright. It said to choose the model that balances speed or latency, meaning how long a response takes, against output quality for the specific use case. A generated answer in that run offered Claude 3 Haiku as an example, and the judge accepted this as additional detail.

Applied to the retailer, the team decides how long a shopper can wait and how good the assembly advice must be, then selects the Claude model that meets both requirements.